A nightly backup at Marek's hosting company trips the same disk activity alert, and the whole team knows to ignore it. Marek has Claude checking dashboards from the team's Slack alerts channel, and he doesn't want to explain this harmless alert in every prompt.

Claude Tag has a place for that knowledge. Marek opens the channel's **Configure** page and finds the **Channel instructions** field. There he lists the alerts that his team already treats as false alarms, and Claude skips them in its checks.

His entry might name the nightly backup disk alert and one noisy staging alert. The list is meant for alerts the team has already judged to be false alarms. The checks themselves read dashboards and alert state through the channel's required Monitoring connection, such as Datadog, Sentry or PagerDuty.